Four skills share the partner-management work in one Claude marketplace plugin. Quarterly Business Reviews come from `generate-qbr`, and pre-meeting briefings come from `partner-briefing`. Items waiting for a customer admin's approval are handled by `pending-approvals-triage`, while the one-screen view of the whole partner portfolio is the job of `portfolio-pulse`. All four are included in the plugin called EULER for Partner Managers.